Kwame looks after a span export that carries five short request headers. He wants to replace one of them and assumes size can't be a concern, since all five together are only a few hundred characters.

The Claude API counts differently when a telemetry destination update sets a header value. The resulting header set must stay within the same limits as on create, and each stored value that the request doesn't set counts as 4,096 bytes toward the 16,384-byte limit, because its real length can't be read. Four untouched headers already add up to 16,384 bytes.

So, to change one header of a destination that has four or more other headers, Kwame sends the values of the others again in the same call to `POST /v1/organizations/telemetry_destinations/{destination_id}`. He also includes `endpoint_url`, which any request that sets a header value requires. The current URL is accepted.